A school-bus routing assistant should show a maintenance banner when the company's encryption key is turned off and clear it when service returns. Today its developer flips the banner by hand after reading error logs.

On the Claude API, organization webhooks (beta) can supply both signals for customer-managed encryption keys (CMEK), the arrangement in which the key lives in the customer's key management service (KMS). An organization with these webhooks can get an event after someone disables a key or removes Anthropic's access to it, and another event when the key works again. The first raises the banner and the second lowers it.

Some cases send no event, so an encryption key event might not arrive. The developer keeps one more check: while a workspace's key is disabled, its Messages API requests return a 400 error with the code `cmek_key_disabled`.